**What is Claude Code, and where do I actually control it from?**

Claude Code is Anthropic's coding product, and you use it by handing Claude a piece of engineering work. Anthropic's product page gives three examples of different sizes: a bug fix, a test, and a migration that takes several days. You set its permissions, so the limits on what it may do come from you. While the work proceeds, you steer it and review it from any of five places: your desktop, your terminal, your IDE (the editor environment where you write code), Slack, or the web.